An account manager at an agency on Claude's Team plan made a proposal deck with Claude and wants to send it to a client outside the company. She is unsure who can already see it and whether a link will work for the client.

A Claude artifact, meaning anything Claude makes for a user such as a deck or document, is visible only to its creator until they share it. So far, only she can see the deck.

On Team and Enterprise plans, shared links stay inside the organization. For the client to open hers, an Owner or Primary Owner has to turn on External sharing in Organization settings > Artifacts. The rule differs for individual accounts: on Free, Pro and Max plans, a user can share an artifact with anyone who has the link.